**Claude API cost optimization is iterative**

Cost optimization on the Claude API is an iterative process. Its result is a position on the cost-quality frontier, also called the Pareto frontier: the set of configurations where cost cannot fall further without accuracy falling too. That frontier moves over time for three reasons. The workload changes, new models ship, and the eval set grows to include the edge cases that production traffic sends. A configuration that is best today may therefore not stay best.